**Q: I have one narrow, well-defined job for the Claude API and need it to run dependably. Workflow or agent?**

Use a workflow. A workflow is a predefined series of calls to Claude, and it is better suited than an agent to solving specific, well-defined problems. Its execution is also more predictable and reliable.

An agent hands Claude a set of basic tools and leaves the planning to Claude. That is valuable when you don't know which tasks will arrive, but it brings less predictable behavior and a lower successful completion rate. Since you already know the problem, you can lay out the sequence of calls yourself. Expect to spend more time on planning and design at the start.